Before a ticketing startup picks a cloud for its event-description writer, the lead engineer fills in a comparison sheet. One row asks whether the SDK can automatically resend a refused Claude request to another model, and whether any provider offers that as more than a beta.

The feature is client-side fallback, and the row reads the same in every supported column: available, in beta. Seven platforms support it:

- Claude API
- Claude Platform on AWS
- Amazon Bedrock
- Amazon Bedrock (bedrock-runtime)
- Claude Models on Google Cloud (Anthropic managed)
- Claude Models on Google Cloud (Google managed)
- Microsoft Foundry

Changing providers within this list doesn't change the status. The feature is SDK middleware for the Messages API, and it handles calls to the SDK's beta Messages methods. The engineer can mark the row as equal and decide on other grounds.